**Q: I was going to match Jira Cloud users to my own records by email, since every user object includes `emailAddress`. That's safe, isn't it?**

It isn't safe, because the field is not always there. Jira Cloud hides email addresses unless the user has made them public, so your code should not rely on `emailAddress` being present. The `jira-api` skill's endpoint reference in Anthropic's anthropics/claude-tag-plugins repository gives this warning directly.

The identifier to use is `accountId`, which the Jira Cloud REST API uses for users everywhere. `GET /rest/api/3/user` takes an `accountId` parameter to fetch one person, an assignee is set with `{"accountId":"..."}`, and watchers are added and removed by `accountId` as well.